`/ip-clause-review`, a skill for reviewing intellectual property terms in Anthropic's claude-for-legal repository, asks whether a license grant matches the scope of what is being licensed. It illustrates the point with wording: a license to "use" the deliverable is narrower than a license to "use, modify, and create derivative works." The question is the first item in the skill's cross-clause consistency step, where IP clauses are compared with one another rather than read separately.